**Keeping huge pages out of the planner's view**

Lena writes a guidebook covering many parks. Her single agent looks up each park in turn, and every enormous page it opens piles into the same context as the pages before it. Her workaround is restarting the agent for each park and pasting the results together by hand.

The orchestrator pattern in Claude Managed Agents (beta `managed-agents-2026-04-01`) provides that separation directly. A frontier orchestrator breaks up the question, and each worker instance researches one focused sub-question in its own session thread. The large web pages a worker reads never enter any other agent's context, whether another worker's or the orchestrator's.

Lena defines one search worker with `web_search` and `web_fetch` and lists it in the orchestrator's `subagents.predefined_agents`. The orchestrator sends one brief per park to parallel workers, receives distilled findings and synthesizes the answer.